**I'm building a plugin marketplace for Claude Code and don't want to push to a remote for every test. Can I point it at a folder on my laptop?**

Yes. Use the `directory` source type in `extraKnownMarketplaces`, the Claude Code setting that registers plugin marketplaces by name. It takes a `path` field holding a local filesystem path:

```json
{
  "extraKnownMarketplaces": {
    "team-tools": {
      "source": {
        "source": "directory",
        "path": "/path/to/marketplace"
      }
    }
  }
}
```

The `directory` type is meant for two situations: development, like yours, and a marketplace that your organization deploys to each machine. A related type, `file`, also takes `path`, but there the path leads to a `marketplace.json` file.